**Q: New to MCP here. What exactly is a "Server Card" and what goes in one?**

An MCP Server Card is a static metadata document that describes a remote Model Context Protocol server. It comes from SEP-2127 (Final, created 2026-01-21), and its purpose is to let clients discover and connect to servers without knowing beforehand that they exist.

A card holds three kinds of information:

- **Identity:** `name`, `version` and `description`, plus the optional `title`, `icons`, `repository` and `websiteUrl`.
- **Remote transport endpoints:** URLs, headers, variable templates and supported protocol versions.
- **Optional namespaced `_meta` data** for non-standard metadata.

That is the high-level shape as accepted. The precise field set is defined by the current specification in the `experimental-ext-server-card` repository.